RingCentral Phone for Claude is a beta release. The plugin's listing on the Claude marketplace describes the beta as "an early step toward bringing RingCentral communications into the AI tools people use every day". The same listing states that the experience will continue to improve with feedback, which marks the plugin as still developing.